A travel booking company calls Claude in three ways: directly through the Claude API, through Amazon Bedrock, and in Claude Managed Agents sessions. It wants to label each request with the travel agency it serves, and plans to attach one header everywhere.

The label is a user profile ID, the `uprof_` value that lets Anthropic tell one end customer's traffic from another's. A single header won't cover all three paths.

On the Claude API, the ID belongs in the `anthropic-user-profile-id` header. Amazon Bedrock differs: there the ID goes in the request body instead of that header. With any cloud platform, the platform also determines which organization holds the profiles, which is worth checking before creating the first one. Claude Managed Agents sessions ignore user profile IDs, so sending one doesn't attribute a session to an agency.